**Context editing changes what Claude sees. Won't that invalidate the thinking blocks in my conversation?**

No. On Claude models with preserved thinking, such as Claude Sonnet 5.6, the prefix check verifies that the content before each thinking block is unchanged, and it compares what you sent. What Claude ended up reading isn't the basis.

Context editing and compaction at a token threshold alter only what Claude reads, so neither ever counts as a change. Don't extend that to on-demand compaction, which has its own conditions for kept thinking to remain valid. Trimming or summarizing older turns in your own code is also different, because it changes the messages you send ahead of the thinking you keep.